A workflow run in which an agent fails does not necessarily end there. In Claude Managed Agents (beta), where a run executes an agent-written program that runs many agents, the server usually runs the failed agent once more on a new thread while the other agents keep working. If the agent fails again, the program can handle the failure or let it end the run. A run with a handled failure can still end `completed`, so tell the agent that the session runs to report what failed.